**Let Claude's reply be the first thing after the block**

When the turns retained after a summary begin with Claude's answer to a request, and the summary covers precisely that request's `messages`, the boundary is sound. This matters on models with preserved thinking, including `claude-fable-5-1`, under the Claude API's `compact-2026-09-04` beta. Other cut points can go wrong: the retained portion might start with the same role that ended the summarized portion, or with a mid-conversation `role: "system"` message. The API merges such a message into the last summarized one, which breaks the rule for the first kept message and the retained thinking with it.